A cloud session that hits its lifetime limit on a Claude Code self-hosted runner, v2.1.260 or newer, can pick up again when its user sends another message, because the runner releases it instead of ending it. Termination follows only for a session that remains on the runner after a grace window, set by `SELF_HOSTED_RUNNER_MAX_LIFETIME_GRACE_MS`. Earlier versions ended the session as soon as the limit arrived. The limit itself comes from `--kill-session-after-min`, in the self-hosted environments public beta for Team and Enterprise plans.